**Q: Once something from my Claude chat lands in Goodnotes, is it just a read-only export that I can look at?**

No. The Goodnotes listing in the Claude marketplace says that users can move their ideas from the chat to the page and then refine, annotate and share them in the Goodnotes app. It applies this to three kinds of content: text, flowcharts and images. A flowchart drafted during a conversation, for example, could be moved into Goodnotes, annotated there and then shared. The same listing describes the output as editable Goodnotes files, which fits with that follow-up work taking place in the app.